**No working directory and no tools for a reformatting call**

When a call merely reshapes text supplied in its prompt, it has no files to open. The April 22, 2026 Claude Cookbook vulnerability detection agent, built on the Python Claude Agent SDK, has such a call: converting triaged findings into JSON. Its `ClaudeAgentOptions` therefore leave out `cwd` and give `allowed_tools` an empty list, while still appending the scope statement `ENGAGEMENT_CONTEXT` to Claude Code's preset system prompt. The notebook names this object `report_options` and uses it for the report step.

```python
MODEL_NAME = "claude-opus-4-7"
report_options = ClaudeAgentOptions(
    model=MODEL_NAME,
    system_prompt={"type": "preset", "preset": "claude_code", "append": ENGAGEMENT_CONTEXT},
    allowed_tools=[],
)
```